**Using `extract_between_tags(...)[0]` for a single tagged JSON object**

Indexing the result of `extract_between_tags` with `[0]` selects the first match, which is how the Claude Cookbook recipe "Prompting Claude for JSON mode" (March 3, 2024) handles one JSON object that Claude wrapped in one XML tag. The Python helper returns a list of strings, and the selected string goes to `json.loads`. Here `message` is Claude's reply text.

```python
import json
import re

def extract_between_tags(tag: str, string: str, strip: bool = False) -> list[str]:
    ext_list = re.findall(f"<{tag}>(.+?)</{tag}>", string, re.DOTALL)
    if strip:
        ext_list = [e.strip() for e in ext_list]
    return ext_list

athlete_sports_dict = json.loads(extract_between_tags("athlete_sports", message)[0])
```